A freelance developer building an attendance tool for a tutoring agency wants her own server to be told the moment a Zoom lesson begins, so she does not have to keep asking Zoom. What she needs is a webhook receiver, an endpoint that Zoom calls when a meeting event occurs. The partner-built Zoom plugin in the anthropics/knowledge-work-plugins repository shows one in Step 3 of its "Meeting Details with Event Subscription" use case. It is a Node.js Express server that parses bodies with `express.json()`, uses the `crypto` module for signature checks, and accepts `POST /webhooks/zoom` on port 3000. The secret comes from the `ZOOM_WEBHOOK_SECRET` environment variable.

```javascript
const express = require('express');
const crypto = require('crypto');

const app = express();
app.use(express.json());

app.post('/webhooks/zoom', async (req, res) => {
  const WEBHOOK_SECRET = process.env.ZOOM_WEBHOOK_SECRET;
  // validation, signature check, event handling
});

app.listen(3000, () => {
  console.log('Webhook server running on port 3000');
});
```